**New skill or new version: choosing the right `POST`**

Whether a `skill_id` already exists determines the create call in the Claude Skills API. With no skill yet, the request goes to the top-level collection, `POST /v1/skills`, and makes one; this is CreateSkill. With a skill already in place, such as `skill_abc123`, posting to the top level would make another skill rather than extend the existing one. The request for an added version goes under the skill instead:

```http
POST /v1/skills/skill_abc123/versions
```

That operation is CreateVersion. No beta header is needed for either.